`attributionProject` is a Claude Code setting that names the claude.ai Project your usage is reported under. It can go in any settings file: user, project, local or managed. `attributionProjectPolicy` is the organization-level key; it sets the organization's default Project for usage reports and goes only in managed settings, which the organization deploys.